**Briefing: what Claude can read through the Trello connector**

*Subject.* The Trello connector, listed in the Claude marketplace, links Claude to a user's Trello content. This briefing covers its read tools, one use centred on viewing work, and the listing's statement on security.

*Read tools.* Eight of the connector's tools carry the `trelloRead` prefix, and each is named for a kind of Trello object. In alphabetical order they are `trelloReadBoard`, `trelloReadCard`, `trelloReadChecklist`, `trelloReadInbox`, `trelloReadList`, `trelloReadMember`, `trelloReadPlanner` and `trelloReadWorkspace`. Together they span boards, cards, checklists, the Inbox, lists, members, the Planner and workspaces.

*A viewing and scheduling request.* Among the uses in the marketplace entry is one for users who want a clear picture of what is on their plate and time scheduled to handle it. The prompt offered as an illustration reads, "Show me any Trello cards due this week and book focus time on my calendar to get them done." It begins with a request to see cards and ends with a request to reserve time for the work.

*Security statement.* The Trello listing says that all communication between Claude and Trello is encrypted for privacy. It adds that the same communication is authenticated using security best practices. Both points are the listing's own claims, and both are worded to cover all communication between the two services.